**I figured Anthropic must be able to reach our key endpoint, so an air-gapped cluster rules out Workload Identity Federation. Correct?**

That's mistaken. Workload Identity Federation (WIF) for the Claude API normally relies on an OIDC-capable identity provider with a reachable JWKS endpoint, the place where the public keys that verify JWT signatures are published. For an air-gapped cluster, a JWKS document that you can paste takes the place of that endpoint.

Two other requirements still apply. Whoever configures WIF needs the admin role in the Anthropic organization, and the workload itself must be able to obtain an identity token from that identity provider. With the role, the keys (reachable or pasted) and a workload that can get its token, you have what setup asks for.